**Q: I've worked on antigen selection for years, so I want specifics. What exactly does the vaccine feature of the EDEN by Basecamp Research connector predict, and is there a validation number?**

The feature is called EDEN-Immunogenicity, the connector's vaccine target prioritisation capability. It predicts the probability that a protein-coding antigen will trigger an immune response. The prediction uses EDEN embeddings, the representations produced by EDEN, Basecamp Research's biological foundation model. For validation, Basecamp Research reports an AUROC (area under the receiver operating characteristic curve) of 0.85 on external validation data. That figure is the company's own, given in its Claude marketplace listing. The connector's tool list includes `predict_immunogenicity`, and the connector is for research use only.